# Questions about exporting Office agent telemetry to your own collector

**Does a custom OpenTelemetry collector require Claude.ai Enterprise?**
No. Office agents can export to it from Claude.ai Enterprise (OAuth) and from direct-provider deployments on Amazon Bedrock, Google Vertex AI or a gateway. Enterprise gets the full audit trail, with user identity (`user.email`, `user.account_uuid`, `organization.id`), MCP server metadata and file upload records. Direct providers get only the core audit trail of prompts, tool inputs and outputs, and document URLs.

**Which attributes count as the audit payload?**
The ones marked [content] in the span schema, since they carry user-generated data. They are spread through the trace for each user turn, which is a tree of parent and child spans using up to five span types.

**How can I spot turns that failed?**
Look at `agent.query`, the root span for the turn. On failure it includes `error.name`, the class name of the exception, and `agent.query_phase`, which tells you at what phase the query broke down.

**Is there a setting that turns prompt caching on for the add-in?**
The add-in requests prompt caching unconditionally. Whether you see evidence of it depends on the provider. The `agent.stream` span, emitted per API call to Claude, sets `cache_read_tokens` (tokens served from the prompt cache) and `cache_creation_tokens` (tokens written to it) from the provider's API response, and leaves them out when the response has no such fields.

**Why don't my Vertex AI traces show cache tokens?**
Prompt caching is available for Claude Platform, but at the time Anthropic described this export, Vertex AI and Bedrock were not yet returning those fields through the add-in's client. They will show up on their own after your provider adds support.